Code written for the older 0.x line of scvi-tools sets up data through a different path than code written for 1.x. Under 0.x, the setup step lived in `scvi.data`:

```python
scvi.data.setup_anndata(adata, ...)
```

Version 1.x, which the troubleshooting guide in Anthropic's bio-research plugin labels as current, reaches that step through the `SCVI` model class instead:

```python
scvi.model.SCVI.setup_anndata(adata, ...)
```

That guide presents the shift to `scvi.model.SCVI.setup_anndata` as a key API change between the two version lines.